ZSky is a finishing tool rather than a generator. The Claude marketplace listing for the plugin says it generates no images, video or audio and writes no prompts. What it does instead is work on images the user already has, turning them into outputs such as YouTube thumbnails, matched ad sets, product shots on a backdrop and contact sheets.